Account settings affect how Zoom users are created through the REST API. Two cases are said to vary with those settings: users created with custCreate and SSO (single sign-on) users. This caveat comes from the user management example doc in the rest-api skill of the partner-built Zoom plugin, a Claude plugin for planning, building and debugging Zoom integrations that is published in Anthropic's knowledge-work-plugins GitHub repository.